Seven reference files, one per common business domain, are suggested for documenting a company's data with Anthropic's Data Analyst plugin. Each domain gets a file of its own: `revenue.md`, `users.md`, `product.md`, `growth.md`, `sales.md`, `marketing.md` and `support.md`. The suggestion comes from the data-context-extractor skill, whose domain template in the anthropics/knowledge-work-plugins repository supplies the Markdown layout for creating such files.